Public and Private are the two initial visibility options offered when you create a classic project in Claude on a Team or Enterprise plan. Public lets everyone in your organization view and use the project. Private limits viewing and use to invited members. Both choices assume that your organization has public projects and project sharing enabled, since admins can turn either off. The new version of projects (beta) is always private to its creator and can't be shared.